**Is this plugin following its marketplace's default?**

An organization-owned Claude Enterprise plugin without its own organization-wide installation setting borrows the default of the marketplace that contains it. With no default either, it is `not_available` (hidden). Giving the plugin its own organization-wide setting overrides the default and detaches it, while deleting that setting reattaches it. To see the outcome through the Plugins API, read `organization_installation_preference` for the resolved value. The flag that marks a value borrowed from the marketplace is:

```
organization_installation_preference_inherited: true
```